Analysts at a regional grocery chain dislike their reporting tool's menu of six fixed reports. They want to type whatever question is on their mind, such as how a rainy week lined up with soup sales. Noor, the developer, cannot build a menu item for every such question.

An agent built on the Claude API addresses this. Claude is given a set of basic tools and forms its own plan for using them. Because it can combine those tools in unexpected ways, it completes a wide variety of tasks, making task completion far more flexible and the user experience more flexible than with a workflow, a predefined series of calls to Claude.

Noor provides basic tools for querying sales and looking up weather, and lets analysts ask freely. The trade-off is a lower successful task completion rate and harder testing than a workflow.